Checking stock, weighing the result, deciding on the next lookup, and carrying that reasoning into the user's next question are all possible for an agent on the Claude API that combines tools with thinking. The reasoning between calls is interleaved thinking, available on every model with adaptive thinking and, for deprecated extended thinking, only with a beta.

```text
Assistant: [thinking] [tool_use: get_weather]
User:      [tool_result: 20°C, sunny]
Assistant: [thinking] [text: It's 20°C and sunny in Paris.]
```

Either `thinking` block can be missing. The agent keeps its reasoning by sending the blocks back, which the tool runner does automatically.